McDonnell Douglas burden-shifting, as described in the element templates for the claim-chart skill in Anthropic's claude-for-legal repository, governs what follows the prima facie case in a Title VII disparate treatment claim. The burden first moves to the defendant to articulate a legitimate nondiscriminatory reason. It then returns to the plaintiff to show pretext. The template adds an instruction for the claim chart: "The chart should separate prima facie evidence from pretext evidence."